`mount_path` on a file resource in a Claude Managed Agents session must be an absolute path. `/data.csv` meets the rule, while the relative form `data.csv` does not. The field sits next to `type` and `file_id` in an entry of the `resources` array passed at session creation, shown here in TypeScript:

```ts
resources: [{ type: 'file', file_id: uploaded.id, mount_path: '/data.csv' }]
```